**Is a folder of good summaries enough to fine-tune Claude?**

*Our attorneys have rewritten a bunch of summaries by hand. I figured I'd train on those rewrites alone.*

The rewrites are only half of it. A dataset for fine-tuning Claude on legal summarization should contain the original legal documents alongside your corrected summaries, so that Claude learns the behavior you want. Build it from the problematic examples, meaning the cases where Claude's summary was inadequate because it missed a critical legal detail, misread the context or used inappropriate terminology. For each such case, keep the document that was summarized and the attorney's corrected version together. Fine-tuning, which retrains the model on this curated dataset, is currently available only through Amazon Bedrock.